**How to add retrieved examples to a Claude ticket classifier in Python**

Retrieval-augmented generation (RAG) places relevant stored text into a prompt. These steps follow `rag_classify` from the Claude Cookbook guide "Classification with Claude", which sorts insurance support tickets with the Anthropic Python SDK and Claude Haiku 5.5. Here `vectordb` is the guide's `VectorDB` object holding embedded training tickets, and `categories` is a string of category definitions.

1. **Retrieve.** Call `vectordb.search(X, 5)` for ticket `X`. The method's signature is `search(query, k=5, similarity_threshold=0.75)`. It embeds the query with VoyageAI's `voyage-2`, scores it with `np.dot(self.embeddings, query_embedding)`, orders the scores with `np.argsort(similarities)[::-1]` and returns up to `k` matches at or above the threshold. Each match is a dict with `metadata` and `similarity`. An empty database raises a `ValueError`.
2. **Format.** Turn every match into a few-shot example (a solved case shown in the prompt) using XML `<query>` and `<label>` tags.
3. **Inject and ask.** Fill the `<categories>`, `<ticket>` and `<examples>` sections, then request the label.

```python
MODEL = "claude-haiku-5-5"

def rag_classify(X):
    rag = vectordb.search(X, 5)
    rag_string = ""
    for example in rag:
        rag_string += textwrap.dedent(f"""
        <example>
        <query>
        "{example["metadata"]["text"]}"
        </query>
        <label>
        {example["metadata"]["label"]}
        </label>
        </example>
        """)
    prompt = (
        textwrap.dedent("""
        You will classify a customer support ticket into one of the following categories:
        <categories>
        {{categories}}
        </categories>
        Here is the customer support ticket:
        <ticket>
        {{ticket}}
        </ticket>
        Use the following examples to help you classify the query:
        <examples>
        {{examples}}
        </examples>
        Respond with just the label of the category between category tags.
        """)
        .replace("{{categories}}", categories)
        .replace("{{ticket}}", X)
        .replace("{{examples}}", rag_string)
    )
    response = client.messages.create(
        messages=[{"role": "user", "content": prompt}],
        stop_sequences=["</category>"],
        max_tokens=4096,
        model=MODEL,
    )
    text = "".join(b.text for b in response.content if b.type == "text")
    return text.split("<category>")[-1].strip()
```

The stop sequence ends generation right after the label. The last two lines join only the text blocks of the response and keep whatever follows `<category>`.